**Subscribing to a share in the Zoom Video SDK for Windows**

Subscribing to another user's share is done with an `IZoomVideoSDKShareAction*`, and a Windows app receives one when share status changes, in the delegate method `onUserShareStatusChanged(IZoomVideoSDKShareHelper* helper, IZoomVideoSDKUser* user, IZoomVideoSDKShareAction* shareAction)`. A change in content type goes to `onShareContentChanged` and a change in size to `onShareContentSizeChanged`. A share that cannot start is reported by `onFailedToStartShare`, while a subscription that fails is reported by this `IZoomVideoSDKDelegate` method:

```cpp
void onShareCanvasSubscribeFail(IZoomVideoSDKUser* user, void* handle,
                                IZoomVideoSDKShareAction* shareAction) override {
    // Called when share subscription fails
}
```